The toolset named `computer_toolset_20260801` is what an application declares for computer use when it moves to Claude Fable 5.2. It takes the place of `computer_20251124`, the earlier computer use tool. The replacement is required on every platform that offers Claude Fable 5.2 except Amazon Bedrock. That covers the Claude API, Claude Platform on AWS, Claude Models on Google Cloud (both Anthropic managed and Google managed) and Claude in Microsoft Foundry. On those platforms, keeping `computer_20251124` in a Claude Fable 5.2 request produces a 400 error.